A student building a Zoom bot for her robotics club knows she needs one object to handle chatbot commands and another to query Team Chat. With an empty file open, she isn't sure where each class comes from.

The Multi-Client Pattern example in the Zoom plugin's rivet-sdk skill, part of Anthropic's knowledge-work-plugins repository, imports each Zoom Rivet client from its own module:

```javascript
import { ChatbotClient } from "@zoom/rivet/chatbot";
import { TeamChatClient } from "@zoom/rivet/teamchat";
```

`ChatbotClient` comes from `@zoom/rivet/chatbot`, and in the example it registers the slash commands. `TeamChatClient` comes from `@zoom/rivet/teamchat`, and the example uses it for the Team Chat API lookup. These two imports are the "two modules" in the pattern's full title, Multi-Client Pattern (Two Modules, Two Ports). Her file begins with both lines, and she then constructs one client from each class.